To connect a bucket from the Claude Console while setting up to offer Enterprise Frontier Safeguards (EFS) on Claude Platform, an admin brings in the cloud team, since part of the work takes place in the company's cloud account. Any customer-managed key that the company uses is created and registered too. The starting point is platform.claude.com/data-controls/retention, the Data retention page, with **Organization** chosen at the top. Under **Storage destinations**, the option to follow is **Connect storage**.